On Amazon Bedrock (`bedrock-runtime`), opting in to per-message effort happens inside the request body. Per-message effort is the beta that lets an effort-only `system` message give later turns of a Claude conversation a new effort level. The other platforms receive the beta value as a header, while `bedrock-runtime`, which covers the InvokeModel API, expects it as an entry in the `anthropic_beta` array. This JSON fragment shows only that field:

```json
{
  "anthropic_beta": ["mid-conversation-output-config-2026-07-01"]
}
```